**Q: How do I see what the best-ranking Etsy listings do for a search phrase?**

Use the `learn-from-top-listings` skill, which is part of the Keyword Research for Etsy plugin in the Claude marketplace. For a given search phrase, the skill shows how the top Etsy listings write their titles, how they write their tags, and what they charge. It also finds words for the seller's own product, so the research feeds back into that seller's wording. According to the plugin's listing, the skill is meant for moments such as a seller asking what ranks for a keyword.